The write-spec skill is part of the product-management plugin in Anthropic's GitHub repository anthropics/knowledge-work-plugins. Its job is to write a feature specification or a product requirements document (PRD), starting from a problem statement or a feature idea. The skill's argument hint is "<feature or problem statement>", and its usage line is:

```
/write-spec $ARGUMENTS
```